**Two appends after a multi-tool turn (Python)**

After Claude requests several tools in one turn, an Anthropic Python SDK client adds exactly two entries to its message list. First comes the assistant turn, with `response.content` from `client.messages.create` as its content. Second comes one user message built by running each requested tool through your own function, here `process_tool_call`, and pairing the output with the call's `id`. Those paired entries are `tool_result` blocks.

```python
def get_time(location):
    return f"The time in {location} is 12:32 PM."  # placeholder value

def process_tool_call(tool_name, tool_input):
    if tool_name == "get_time":
        return get_time(tool_input["location"])
    raise ValueError(f"Unexpected tool name: {tool_name}")

tool_calls = [block for block in response.content if block.type == "tool_use"]
results = [
    {
        "type": "tool_result",
        "tool_use_id": tool_call.id,
        "content": process_tool_call(tool_call.name, tool_call.input),
    }
    for tool_call in tool_calls
]
messages.append({"role": "assistant", "content": response.content})
messages.append({"role": "user", "content": results})
```